The PR Review Toolkit plugin on the claude.com marketplace contains six named agents: Comment Analyzer, PR Test Analyzer, Silent Failure Hunter, Type Design Analyzer, Code Reviewer and Code Simplifier. Each name points to the part of a pull request review that the agent handles, from documentation accuracy through to code clarity.